# Three Tiers of Feature Support in the Zoom Meeting SDK for Web

The Zoom plugin, a partner-built Claude plugin for planning, building and debugging Zoom integrations in the anthropics/knowledge-work-plugins repository, includes a browser support reference in its Meeting SDK skill. Its feature matrix covers six platforms: Chrome, Firefox, Safari, Edge, iOS/iPadOS and Android. Many of the rows fall into one of three tiers.

**Available on all six.** Sending and receiving audio, PSTN (telephone network) call in and call out, breakout rooms, the waiting room, in-meeting chat and file sending in chat, cloud recording, closed captioning, live transcription, live translation, RTMP live streaming and webinar Q&A are marked as supported on every platform. Receiving 720p video, receiving a screen share and viewing a whiteboard belong here too, as does encryption with TLS 1.2 + AES-GCM.

**Available under a condition or on fewer platforms.** Three features reach all six platforms only when SharedArrayBuffer is available, which means COOP/COEP headers must be enabled: sending 720p video, 1080p video for webinar attendees, and background noise suppression. A second group is limited by platform. Sending a screen share, giving remote control and editing a whiteboard work on Chrome, Firefox, Safari and Edge, and are unsupported on iOS/iPadOS and Android. Sending a share from Safari carries extra version conditions in Client View.

**Available nowhere.** End-to-end encryption (E2EE) is unsupported on all six platforms, and so is being remote controlled.

Several pairs in the matrix are asymmetric. An Android participant can watch a shared screen but cannot send one, and can look at a whiteboard but cannot edit it. A participant on Chrome, Firefox, Safari or Edge can give remote control, while the row for being remote controlled is unsupported on every platform.